Suppose an engineer wonders whether Claude traces are locked to a fixed set of vendors. They are not. The Claude API and the Anthropic SDK produce OpenTelemetry traces, each one a full record of a request through a system, and these can go to whichever backend the engineer runs, whether or not Anthropic lists it as a partner. The backend needs to speak the OpenTelemetry Protocol (OTLP), and support for that protocol is what makes it eligible.